**What comes before `Not published: Claude sent the same content again`**

This Claude Code line follows an earlier event in the same session: a publish was turned away because the artifact already had a newer version. That version may have come from an editor of the artifact or from another of your sessions, among other origins. When Claude later repeats the publish, Claude Code can stop it and show the line under the Artifact tool call, leaving the artifact unchanged.